A procurement lead at a publishing group has the online checkout for Claude open in one tab and her company's purchasing rules in another. The rules say that vendors are paid against an invoice, and the editorial director has also asked for a dedicated person at Anthropic to help the rollout succeed.

The online, self-serve route isn't the right one for her. Three needs point an organization to a sales-assisted Claude Enterprise plan: invoicing, dedicated customer success management, and paying in a currency other than USD. Any one of them is a reason to contact Sales, and she has two. Her next step is to reach Anthropic's Sales team at claude.com/contact-sales and set up the plan with them. Sales-assisted Enterprise has a 50-seat minimum, with the same features and seat pricing as self-serve.